A niche Model Context Protocol (MCP) SDK that targets one use case or tries out experimental features does not have to ship a stable release, be feature complete or commit to an update timeline, and it may stay at its level. Users of such an SDK get none of those guarantees. The level that fits it is Tier 3, "Experimental", in the SDK tiering system of SEP-1730, created on 2025-10-29 and kept as a historical record that omits later protocol changes.